**Q: My skills already sit in the sandbox. Can I point a Bedrock agent at `/mnt/memory/skills`, or at a path with the session ID templated in?**

Neither works. For Claude Managed Agents on Amazon Bedrock, a `sandbox_path` entry in the `skills` array names a folder in the session's sandbox that contains skills, and its `path` cannot be `/mnt/memory` or anything under it, because sessions write there. Template variables are not allowed in it either.

The beta Create Agent endpoint (`POST /anthropic/v1/agents`) expects an absolute path of up to 1024 printable ASCII characters with no ".." segment. This entry meets the rules:

```json
{"type": "sandbox_path", "path": "/opt/team-skills"}
```

The session's agent also needs the `read` tool enabled.